The LOIS connector for Claude provides two tools, named `ask_lois` and `handshake`. LOIS is Filevine's legal AI assistant, and the connector lets a user ask about the documents in one Filevine matter from inside Claude. Both tool names appear under the Tools heading of the connector's listing in the Claude marketplace.